# Code review: a Python cost estimator for the Claude Team plan

The script under review estimates seat costs using Anthropic's US example prices, which exclude taxes and are subject to change.

```python
# Submitted version
STANDARD = 25
annual_start = STANDARD * 10 * 12      # 10 Standard seats, annual plan
april_upgrade = 80 * 5 * 12            # 5 seats to Premium on April 1
```

**Comment 1: one rate is used for two billing intervals.** The $25 figure belongs to the monthly example, where 10 Standard seats cost $250, due January 1, the first day of the billing cycle. The annual example uses $20 per seat per month, so 10 Standard seats cost $2,400, due on the January 1 start date of the annual subscription.

**Comment 2: the upgrade is not prorated.** Proration limits a charge to the time left in the billing period. Upgrading five Standard seats to Premium on April 1 leaves 275 of 365 days in the subscription year, so the charge that day is $3,616.44 rather than $4,800.

```python
# Revised version
monthly_start = 25 * 10                                # 250
annual_start = 20 * 10 * 12                            # 2400
april_upgrade = round((80 * 5 * 12) * (275 / 365), 2)  # 3616.44
```

**Comment 3: label the output as seat costs only.** If the organization has usage credits enabled, its Team plan bill may also carry charges for usage beyond seat limits. This script does not model those charges, and its output should say so.

Approved once the revised lines and the label are in.